**Q: I saw a Code with Claude session listed for Claude Managed Agents. Is it just a talk where someone shows slides, or do attendees actually build something?**

Attendees build something. The Code with Claude session page on claude.com describes it as "a hands-on build session for Claude Managed Agents," so the work is done by the participants themselves. According to that page, the session covers two stages. First, participants deploy a production-ready agent, starting from scratch. After that, they debug the agent and monitor it live, using the developer console for both tasks. The session description therefore runs past the initial deployment and includes watching and troubleshooting the agent while it is running.